**Choosing exactly which blocks of a Claude request get cached**

To pick the precise point where a Claude Messages API prompt is cached, a developer attaches `cache_control` to an individual content block, as this Python SDK call does on the system text:

```python
import anthropic

client = anthropic.Anthropic()
response = client.messages.create(
    model="claude-opus-5-6",
    max_tokens=1024,
    system=[{
        "type": "text",
        "text": "<long product manual>",
        "cache_control": {"type": "ephemeral"},
    }],
    messages=[{"role": "user", "content": "How do I reset the device?"}],
)
```

Markers placed this way are explicit cache breakpoints; at least one is needed and 4 is the maximum per prompt. When such control is unnecessary, moving the same field to the top level of the request body enables automatic caching, the easiest option.